**`--max-cost-usd <usd>` in `claude plugin eval`**

`--max-cost-usd <usd>` puts a ceiling on the list-price cost estimate of a plugin eval in Claude Code (v2.1.269 or later). It does not limit plan usage, and there is no ceiling by default. `claude plugin eval` checks the ceiling before each run starts. Once it is spent, nothing further starts, but runs already in progress finish, so spend can pass the ceiling by those runs. If any run is left unstarted, the command exits 2 with partial results.